Archive Workspace, an endpoint of the Claude API's beta organization API, can be called with curl at `api.anthropic.com`. The request is a POST with no body, so it sends `Content-Length: 0`. The API key goes in the `Authorization` header as a bearer token, and `$WORKSPACE_ID` is the workspace to archive.

```bash
curl https://api.anthropic.com/v1/organizations/workspaces/$WORKSPACE_ID/archive \
    -X POST \
    -H 'Content-Length: 0' \
    -H 'anthropic-version: 2026-10-21' \
    -H "Authorization: Bearer $ANTHROPIC_API_KEY"
```